"Terms of Service Updates" is a support article in the Anthropic Privacy Center. It covers the changes to Anthropic's Consumer Terms of Service that took effect on April 15, 2024, and presents them as a short list of key changes. The article is a summary and does not reproduce the updated terms. Anthropic encourages users to read the updated Terms of Service in full.